A startup founder who watches token spending closely has a dynamic workflow running in Claude Code, with several of its subagents mid-task. She wants to step out of the conversation and reaches for `←`.

Timing matters here. Pressing `←` or running `/background` moves the conversation to a background session in agent view (research preview), and a running dynamic workflow continues there only when Claude relaunches it. On relaunch, any of the workflow's subagents that were still running at the moment of backgrounding start over and spend their tokens a second time.

Claude Code warns her before that happens. If she presses `←` or runs `/background` while any of those subagents are running, the `Background this session?` dialog states how many there are. Choosing `Stay` lets them finish first, and she can background the session afterward.